**`allowed_hosts` and the web tools in Claude Managed Agents**

`allowed_hosts` is the list of permitted hosts in a Claude Managed Agents cloud environment with `limited` networking. Since October 7, 2026, it also governs the `web_search` and `web_fetch` tools. A `web_fetch` call for a URL on an unmatched host gives the agent a `url_not_allowed` error result, and `web_search` omits results from such hosts. If the list has no hosts, neither tool returns a page or a search result. Environments with `unrestricted` networking and self-hosted environments do not limit these tools.